A phone line is judged on how soon its caller gets any response, so Anthropic's latency optimization cookbook (November 2, 2026) scored that product on the 90th percentile of time to first token and required at least 95% of tasks to be correct. On its synthetic Claude API workload, the setting it chose started answering in 0.65 seconds at p90, got 98.8% of tasks right and cost $0.069 per task. That setting was Opus 5.5 running at low effort with fast mode turned on.